Tomasz builds a language-tutoring agent that keeps notes on each student between lessons. His logging filter needs the folder where those notes live inside the agent's container, and he has been guessing the path by hand.

In Claude Managed Agents, the session object already reports it. A memory store is a named container of text files that persists across sessions. When a session is created with one attached, the object returned by `client.beta.sessions.create(...)` has a `resources` list. In the Python SDK, Tomasz loops over it, keeps the entries of type `memory_store`, and reads `mount_path`:

```python
memory_resource = {
    "type": "memory_store",
    "memory_store_id": store.id,
    "access": "read_write",
    "instructions": "Notes on this student. Check them first and keep them updated.",
}
session = client.beta.sessions.create(
    agent={"type": "agent", "id": agent.id, "version": agent.version},
    environment_id=environment.id,
    resources=[memory_resource],
)
for resource in session.resources:
    if resource.type == "memory_store":
        print(f"Mounted at {resource.mount_path}")
```

Memory stores are part of the Managed Agents public beta, and the API may change before general availability.